Sending the request again is allowed when a Claude Messages API call fails because Anthropic couldn't reach your customer-managed encryption key (CMEK). With the Message Batches API, you don't have to, as it retries those requests until one of two things happens: the key becomes available, or the batch expires. On the Messages API, this failure can be recognized by a 503 status and the error code `cmek_key_unreachable`.